`--base-url` is a global flag of the Anthropic CLI (`ant`), the shell tool that exposes Claude API resources as subcommands. It overrides the API host that a command sends its request to.

```sh
ant models list --base-url https://api.anthropic.com
```

This example names the host explicitly for a model listing. The environment variable `ANTHROPIC_BASE_URL` is another way to override the host in `ant`.